**Q: I've used a few dependency scanners over the years. Am I right that Socket's plugin gives Claude numeric scores out of 100 rather than one overall verdict?**

Yes. The Socket plugin's listing in the Claude marketplace says that, with a single command, Claude returns detailed security scores on a scale of 0–100, and that these scores cover five critical dimensions. You get a breakdown across several dimensions for the packages being audited. The stated purpose is to help you make informed decisions and avoid risky dependencies before they reach production. These claims come from the listing for the Socket MCP server, the dependency scanner built on the Model Context Protocol (MCP).